Whenever a new AI model is announced, Fatima's lab members forward her charts of its public scores and ask whether the group should switch. She is a structural biologist, and none of those charts tell her how the model handles the tasks her group does. The Claude Academy course AI Fluency for Scientists (beta) makes the same point: new models come out often, and their public scores say little about your own work. The course has learners build a personal, repeatable benchmark of five tasks, a way to measure whether AI is improving at the tasks they care about and to decide in advance what they will do when it is. With that benchmark ready, Fatima can tell in minutes whether a new model is better at her work.